A product manager sells a home doorbell camera, and many buyers are small shops. She asks whether those business sales take it out of the household category in the license of its software, the GNU General Public License v3.0. THIRD_PARTY_NOTICES.md in the anthropics/skills repository reproduces that license for FFmpeg 7.0.2.

The license defines a "User Product" as either a "consumer product", meaning tangible personal property normally used for personal, family, or household purposes, or anything designed or sold for incorporation into a dwelling. Doubtful cases are resolved in favor of coverage. "Normally used" refers to a typical or common use of that class of product, regardless of who the particular user is or how they use it. Substantial commercial, industrial or non-consumer uses change nothing unless they represent the only significant mode of use, so shop sales alone do not remove her camera from coverage.